**Paying for the same contract template on every message**

A developer building a contract-drafting assistant sends a long template library ahead of each user message. She wants repeated text billed cheaply, but her users sometimes take ten minutes to reply.

Prompt caching on Claude Platform bills a stored prefix (the unchanged opening part of a request) at a low read price. It comes in two lifetimes:

| Duration | Write price |
| --- | --- |
| 5 minutes (default) | 1.25x the input price |
| 1 hour | 2x the input price |

A miss on either duration charges the entire prefix at the write price instead of the read price. A ten-minute pause outlasts the 5-minute cache, so her templates are written again at 1.25x, while the 1-hour cache survives the pause. She counts the gaps between consecutive requests before paying for the dearer write.